**Finding the RBAC roles tied to one connector in Rust**

To see which role-based access control (RBAC) roles belong to a specific connector in an organization, a program requests `GET /v1/organizations/connectors/{connector_id}/rbac_roles`. The Anthropic Rust SDK types the response as `Page<BetaConnectorRbacRole>`, which differs from the `Page<BetaRbacRole>` returned by `client.beta().organization().rbac_roles().list(...)`. The connector-scoped beta call takes `RbacRoleListParams` and is the `list` method on `client.beta().organization().connectors().rbac_roles()`.

```rust
// role_params: RbacRoleListParams; returns Page<BetaConnectorRbacRole>
client.beta().organization().connectors().rbac_roles().list(role_params).await
```